Claude Code is running a long test suite for Grace, who builds billing software, when she remembers that the fix must leave the public function names unchanged. She doesn't want to cancel the tests, and she doesn't want Claude to rename anything afterwards.

She can steer without stopping Claude by typing the correction and pressing `Enter`:

```text
Keep the public function names unchanged.
```

The message shows as queued in the conversation. If Claude is running tool calls, as it is with her tests, it reads the message as soon as those calls finish, within the same turn, and adjusts before its next step. Pressing `Esc` would have been the other option, but that cancels the running tool call, and Grace wants the test results.